**What `admin_request_created` carries for a connector**

`admin_request_created`, with `request_type` set to `enable_connector`, is the Activity Feed record of a Claude Enterprise member asking for a connector in claude.ai. The member appears as the actor. The activity leaves out the connector's identity, so it shows that a request happened and who made it, and not what was requested. The Activity Feed belongs to the Compliance API and is readable with `read:compliance_activities` or `read:org_audit`.